Savings of 8 to 10+ hours every week, reached by 75% of a company's engineers, were reported in a customer quote that Anthropic published on its financial services page. The same customer said the Claude family, with no single version named, had performed best on the specific tasks it cared about measuring. The time savings came from the company's open source AI agent for creating SQL queries, codenamed goose.